Marisol runs backend services for a company that Anthropic has approved to work with eligibility lists. She has the ID of one version of a list and wants the actual file on her server, but she is unsure which call returns the contents.

The Claude API's Download Eligibility List endpoint does this. It is a `GET` request to `/v1/user_profiles/eligibility_lists/{eligibility_list_id}/content`, and it downloads the file of one version of an eligibility list. Marisol puts her version's ID in place of `{eligibility_list_id}`.

Two conditions apply. Access is restricted: only platforms that Anthropic has approved for this can call the endpoint. It is also in beta, so her request has to carry `platform-efs-attestation-2026-11-05` in the `anthropic-beta` header. Once the file arrives, she should check its length and SHA-256 against the version's `file.size_bytes` and `file.sha256`.